Planned interim analyses, sub-group analyses, exploratory analyses and the tabulation of individual participant data each have a heading under 9.4 Statistical Analyses. So do the general approach, the primary efficacy endpoint(s), the secondary endpoint(s), safety analyses and baseline descriptive statistics, for nine in total. Preceding 9.4 are statistical hypotheses, sample size determination and populations for analyses. All four subsections belong to Section 9, Statistical Considerations, of the protocol outline that the clinical-trial-protocol skill in Anthropic's anthropics/healthcare GitHub repository prescribes.